How many requests will it take to copy 400 cloud conversations into a railway maintenance company's knowledge base? The developer's first estimate is one, since a single page of results can hold that many.

That one call, to the Compliance API's `GET /v1/compliance/apps/sessions/remote`, returns session metadata only: IDs, owners, statuses and timestamps. The transcript, meaning the user prompts, assistant responses, and tool calls and results, comes from `GET /v1/compliance/apps/sessions/remote/{session_id}/messages`, which covers one session at a time. So 400 sessions need at least 400 further calls.

Each of those calls counts twice: against the shared Compliance API rate limit and against a second request budget specific to these two remote session endpoints. Both endpoints are available only to Claude Enterprise organizations, with coverage of some products in beta, and both require a Compliance Access Key with the `read:compliance_user_data` scope.